**The pre-install QA in Legal Builder Hub feels too strict for us and I'm tempted to switch it off. What does it check, and what will happen if I try?**

In Anthropic's Legal Builder Hub plugin, `/skills-qa` exists to run the Legal Skill Design Framework checks on a candidate skill: nine design parameters, three legal failure modes and a trust-surface check. According to the `customize` skill, turning these off "defeats the point", so the skill tells Claude to flag the request as guardrail degradation. If what you want is lower strictness, Claude is instructed to recommend the middle band, out of lenient, middle and strict, rather than disabling the check. Moving from strict to middle reports the same findings but does not block install on the medium band unless you confirm.